A product manager at a design software company is studying how other creative platforms introduce newcomers. She asks where a person who signs up for Runway, the maker of AI tools for video, images and audio, actually begins, and which part of the product carries most of the work.

Anthropic's customer story on Runway gives one answer to both questions: Runway Agent. The agent, launched in June, pairs Claude's reasoning with skills written by Runway's Technical Artists so that someone with an idea for a commercial, display ad or music video can turn it into professional-quality work. According to that story, Runway Agent is now where new users land, and it is also where most creation on Runway happens. A newcomer can start by giving it a brief in plain words, and Claude asks questions when something is unclear.